**Leftover Claude API variables after a move to a cloud provider**

Once a self-hosted Claude Managed Agents server sends its model calls to Amazon Bedrock, Google Cloud, Microsoft Foundry, or a gateway under `inference.provider: gateway`, it runs without a Claude API key. Claude API variables still present in its environment have no effect, unless you have told the server to take a model gateway's key from one of them. The ignored variables are `ANTHROPIC_BASE_URL`, `ANTHROPIC_AUTH_TOKEN`, and `ANTHROPIC_API_KEY`, and the rule covers every `inference.provider` value other than `anthropic`.